The Oxford Economics MCP connector, a plugin for Claude, includes two tools. Their names are EconomicAnalysis and EconomicData. The first deals in narrative answers based on Oxford Economics reports and research, and the second returns numbers, namely economic data and forecasts. The connector's Claude marketplace listing names these two tools and no others.